MVB Bank built its AI automation in-house instead of buying third-party tools. Outside tools could have automated the work, according to Anthropic's case study on the bank, but they had two drawbacks. Business lines would have had to adapt to the tool, and a regulated bank would have had one more vendor to govern. In-house development let MVB shape each solution around its own workflows and keep governance under its direct control.